The skip to **Deploy the correct value** lets a Claude Enterprise MCP tunnel install go from editing a wrong domain or ID directly to deployment. It is allowed if only the domain was wrong. It is also allowed if three things are all true: the install's connect token is on the correct tunnel's page, its certificate authority (CA) fingerprint is there and not revoked, and setup never passed with another tunnel's setup token. Research preview tunnels follow this procedure only on release 3.0.0 or later.